**Q: I noticed a `sandbox/openshell-skills/` folder in the openshell-policy example in claude-quickstarts. Doesn't OpenShell ship that guidance already? What's it for?**

OpenShell ships the guide, but under 0.1.2's docker driver it lands in the wrong container for the agent. The supervisor installs `/etc/openshell/skills/policy_advisor.md` into its own root filesystem, not the filesystem of the workload container. In the reference's end-to-end run, an agent without the guide found `policy.local` but would not guess its API. To fix that, the openshell-policy sandbox image carries 0.1.2's policy advisor guide in `sandbox/openshell-skills/`. Since it is a copy, update it whenever you update OpenShell.